**Our safety team gets permission errors opening Safety Cases in the Cloud Storage bucket. Anthropic writes there without trouble. Who fixes this?**

You do, in Google Cloud IAM. The setup file for Enterprise Frontier Safeguards (EFS, in beta) gives your own team no access for reviewing or responding to Safety Cases, so that grant is a separate step. Reviewers need to list and read files under five folders, all inside the folder named after your Anthropic organization ID:

- `transcripts/`
- `review-cases/`
- `review-summaries/`
- `review-notices/`
- `review-responses/`

Limit read access to those five. People who respond to cases also need to create files, and that create access should cover `review-responses/` only.